**Finding Stripe test card numbers by scenario**

Checking how a Stripe payment flow handles a declined payment, 3D Secure or a fraud test calls for test card numbers suited to each scenario. Developers using Claude can reach those numbers quickly through the Stripe plugin from the claude.com marketplace, whose listing assigns the job to this command:

```
/test-cards
```